A graduate student named Callum wants to find out in an afternoon whether a Model Context Protocol (MCP) server over his lab's local data folder is useful at all. He doesn't want to deal with hosting or packaging yet, though the rest of the lab might want a copy if the idea works.

The `mcp-server-dev` agent skills keep local stdio available as a deployment path for prototyping, which is the stage Callum is at. He asks his coding agent to help build the server and explains that it is a prototype for himself. The path comes with a noted upgrade: when he is ready to distribute, he moves to MCP Bundles (MCPB). An MCPB packages the local server with its runtime in a single `.mcpb` archive, so labmates can install it without setting up Node or Python.